Before trusting notes about Zoom's mobile example apps, a release engineer wants to know how old the code was when someone last compared it with those notes.

The samples validation in the virtual-agent skill of the Zoom plugin (partner-built, in anthropics/knowledge-work-plugins) recorded the latest commit it saw in each repository. Both were dated 2024-10-16. In zoom/virtual-assistant-android-sample the commit was `faab2b6`, and its message references the `OpenUrl` deprecation. In zoom/virtual-assistant-iOS-sample the commit was `dd31e95`, and its message references an update to the URL opening method.

To check whether the notes still match, he can open each repository's history and see whether `faab2b6` or `dd31e95` is still the newest commit. Any newer commit came after the state that the validation observed.